The contact-center samples validation in the partner-built Zoom plugin for Claude carries a warning about public Zoom sample manifests. Some of them contain values that conflict with the configuration expected for embedding Zoom Contact Center. The warning applies to some manifests, not all, and its advice is that those values should be reviewed per environment rather than assumed to be correct.